Eon is a plugin listed in the Claude marketplace at claude.com/marketplace/plugins/eon. The listing describes it as the Eon MCP server, which exposes the Eon AI agent tools and skills to Claude. Those tools and skills cover four areas of work: multi-cloud backup, recovery, inventory, and onboarding. The marketplace page offers an "Add to Claude" link for the plugin.